A web developer converts a typeface from one file format to another without redrawing a single letter, and she assumes that it still counts as the untouched font. Under the SIL Open Font License 1.1, which Anthropic's anthropics/skills repository reproduces in THIRD_PARTY_NOTICES.md for fonts such as Outfit and Work Sans, her converted file is a "Modified Version". The license defines that term as any derivative made by adding to, deleting or substituting, in part or in whole, any components of the Original Version (the files as the copyright holders distributed them), by changing formats, or by porting the Font Software to a new environment. A format change alone meets the definition, so the conditions that apply to Modified Versions, including the restriction on Reserved Font Names, apply to her file.